Recurring work, and work that depends on external systems, can be handled in Claude Code by having Claude run at a set interval. Such a run ends in one of two ways: the user cancels it, or the job finishes, as with a merged PR or an emptied queue. Longer gaps between runs, or responding to events instead of the clock, are the Claude Code team's ways to limit usage. This pattern is the time-based loop, and its commands are `/loop` and `/schedule`.